**HIPAA and the advisor tool: a separate, negative status**

HIPAA status for the advisor tool is "Not eligible". The tool, a beta Claude Platform feature that lets an executor model get guidance from a higher-intelligence advisor model, therefore cannot give HIPAA eligibility to a workload that needs it. Its other data handling status is zero data retention, where it is eligible with restrictions for Covered Models such as Claude Opus 5.6. The two statuses are independent, and the zero data retention one leaves the HIPAA answer unchanged for `/v1/messages` requests with the `advisor` tool.